**Questions and answers: social publishing with the OpusClip plugin for Claude**

*What is OpusClip?*
It is a plugin listed in the Claude marketplace with the tagline "Turn long videos into viral short clips". Its listing says that it makes ready-to-post short clips out of long videos, right inside Claude.

*Does the plugin stop once the clips are made?*
No. OpusClip can also generate platform-ready social copy, the text that accompanies a clip on a social platform, and it can schedule or publish clips. The listing claims support for complete workflows that run from a raw upload to a published short.

*Where do the clips get published?*
They go to the social accounts that the user has connected. Generating copy, scheduling and publishing are all handled from chat.

*Which tools cover social publishing?*
Six tools belong to this group:

- `opusclip_list_social_accounts`
- `opusclip_create_social_copy_job`
- `opusclip_get_social_copy_job`
- `opusclip_create_post_task`
- `opusclip_schedule_publish`
- `opusclip_unschedule_publish`

*Is there a counterpart to the scheduling tool?*
Yes. The list includes `opusclip_unschedule_publish` alongside `opusclip_schedule_publish`. The two social copy tools also form a pair, one named with "create" and the other with "get".

*How large is the full tool list?*
The plugin lists 24 tools in total, so the six publishing tools make up a quarter of them. Every tool name starts with `opusclip_`, including general ones such as `opusclip_whoami`, `opusclip_get_usage` and `opusclip_list_brand_templates`.